Before trusting an organization's analytics reports as a way to work out per-token Claude prices, check what kind of plan the organization is on. For one plan type, `GET /v1/organizations/analytics/cost` and `GET /v1/organizations/analytics/usage` in the Usage and Cost Analytics API account for nothing beyond usage credits. If rates cannot be derived from that data, someone who knows the current rates has to supply them. The plans affected are the seat-based Claude Enterprise plans.